In a document-editing chat on the Claude API, the exact phrasing of the latest revisions may need to survive when history is summarized. Two beta routes preserve it. If the API compacts at a token threshold, the application pauses after compaction and puts those turns back in. If the application requests summaries itself, it can limit the summary to older turns, using the on-demand option called compaction that keeps recent turns.